**Q: We're deploying Claude Desktop through a third-party provider. How do I restrict which folders Claude can work in, and what happens if I don't configure anything?**

Use `allowedWorkspaceFolders`, a managed-configuration key in Claude Desktop on 3P (third-party). It appears in the app as "Allowed workspace folders" and has been available since version 1.2581.0. The value is an array of objects, one per folder:

```json
{
  "allowedWorkspaceFolders": [
    { "path": "~/Projects" },
    { "path": "~/Reference", "mode": "ro" }
  ]
}
```

Claude can read and write in each listed folder unless that entry's `mode` is `ro`. Leaving the key unset allows all folders, while an empty list allows none, so those two states are opposites. The list is also not a complete boundary: shell commands in Code sessions are only partly limited by it.